The initiating-coverage skill in Anthropic's financial-services repository places a verification checklist between Task 3 (Valuation Analysis) and Task 4 (Chart Generation). It has four items:

```
- [ ] Price target determined
- [ ] Valuation uses multiple methods (DCF + Comps minimum)
- [ ] DCF sensitivity table complete
- [ ] Comparable companies table includes statistical summary
```

DCF stands for discounted cash flow, and comps are comparable companies. A valuation resting on only one of those two methods does not meet the second item.